**What the status screen can say about telemetry**

Grace manages observability for an engineering department. A developer's Claude Code usage is missing from her dashboards, and he sends a screenshot of `/status` as proof that his data was delivered. She needs to know how much the screenshot proves.

It proves configuration only. Claude Code 2.1.335 (December 3, 2026) changed the Telemetry row of `/status` to say what the session is set to send to the organization's collector, the service that receives the telemetry. The wording changed because the session can't tell whether the data arrived.

Grace splits the check in two. The developer runs this in his session, and she reads the Telemetry row to see what is set to be sent:

```
/status
```

To learn whether anything was received, she looks at the collector itself.